Tomás runs a tutoring app whose agent sessions on Amazon Bedrock use nothing from S3. Now and then, posting a student's question hangs for a while and occasionally ends in an error, yet his pause button never seems to set anything in motion.

This fits how the beta Send Events endpoint for Managed Agents (`POST /anthropic/v1/sessions/{session_id}/events`) treats the session's sandbox. If no sandbox is running, the request tries to start one. The exception is a request that holds only `user.interrupt` events, which makes no such attempt. In a session with no S3 resource and no S3 skills folder, the request can wait for the sandbox, and it can fail if the sandbox does not start.

Tomás's code should therefore allow for the wait and handle a failed request. Sessions with an `s3_mount` or `s3_object` resource behave differently: there the request does not wait.